The Spanner plugin in the Claude Marketplace includes a single component. That component is a connector, also named Spanner, and the listing marks it "Runs on your computer", meaning that it runs on the user's own machine. Nothing else appears under the listing's "What's included" heading. The plugin as a whole is for connecting to and interacting with Spanner data using natural language.